# How to Move an MCP Standards Track SEP from Accepted to Final

These steps follow SEP-2484 (created 2026-03-27). They apply to Model Context Protocol (MCP) Standards Track proposals (SEPs) that introduce or modify observable protocol behavior, meaning behavior that a conformant peer can detect.

1. **Merge a conformance scenario.** The scenario is an executable test of the SEP's normative requirements. Tag it with the SEP number and get it merged into the conformance repository. Point it at that repository's draft spec-version tag for the upcoming release.

2. **Include a traceability file.** This structured file, named `sep-NNNN.yaml`, accompanies the scenario. Every MUST, MUST NOT, SHOULD and SHOULD NOT in the SEP is mapped either to a check or to a documented exclusion:

   ```yaml
   sep: 1234
   spec_url: https://modelcontextprotocol.io/specification/draft/section#anchor
   requirements:
     - check: sep-1234-foo-present
       text: "MUST include `foo` in the response"
     - text: "MUST be rendered in a monospace font"
       excluded: "Client rendering; not observable at the protocol level"
   ```

   The first row ties a requirement to a check, and the second records why a requirement has none.

3. **Confirm draft version support on both sides.** The conformance harness has to recognize the draft tag as a negotiable protocol version, and so does the SDK under test. This is what ensures that the new requirements are actually exercised in a run.

4. **Pass against the reference implementation.** The scenario must pass when it runs against the SEP's own reference implementation.

The merged scenario, the traceability file and the passing run are the three conditions for the transition, and all of them must hold before the SEP becomes `Final`.

After the spec version ships, the scenario's spec-version tag moves from the draft tag to the dated version. That update happens as part of the normal release process.